**Where is the agent's reply text in a Claude Managed Agents stream (C#)?**

*I expected a single string on the event. How do I print what the agent said?*

The reply arrives as a `BetaManagedAgentsAgentMessageEvent`, and its words sit in a list of content blocks under `Content`. Unwrap each block through `.Value`, keep those of type `BetaManagedAgentsTextBlock`, and read `.Text` from each one. In the beta C# SDK this looks like the following:

```csharp
using var stream = await client.Beta.Sessions.Events.WithRawResponse.StreamStreaming(session.ID);
// Send the user message here.
await foreach (var e in stream.Enumerate())
{
    switch (e.Value)
    {
        case BetaManagedAgentsAgentMessageEvent message:
            foreach (var text in message.Content.Select(b => b.Value).OfType<BetaManagedAgentsTextBlock>())
                Console.WriteLine(text.Text);
            break;
    }
}
```

The `OfType` filter passes over any block that isn't text. Both types come from `Anthropic.Models.Beta.Sessions.Events`.